Going offline for an estimated 10 minutes to think over the whole course and note down first thoughts is part of how students work toward their own policy for AI use. The aim is a policy that is thoughtful, practical and actually followed. In Claude Academy's AI Fluency for Students course, this offline step of the Lesson 5 exercise is named Foundation Building.